`.claude/hillclimb/<flow>/` is the directory layout served by the built-in adapter of the Claude API skill's hillclimb eval tooling. An adapter is the component that turns run files into report state. Data arranged any other way takes two steps: write a function that reads what is available and returns a dict matching the hillclimb state schema (v2), then pass that dict straight to the renderer with `render.render(state)`. The script `build-report.mjs` contains the one-liner to follow.